**Q: I heard you have to install the Chrome extension before Cowork can fill out web forms. Still true?**

No, not on desktop. For tasks that touch websites, Claude Cowork can open sites, read pages, click, type and fill forms. On desktop it does this by default in a browser built into the Claude Desktop app, so there is nothing to install.

If you already use Claude in Chrome, Claude works in your own browser instead. You can change your preferred browser anytime in Settings > Cowork. You can also run a Cowork session directly in the Chrome side panel.

Browser use needs the Claude Desktop app for macOS or Windows to be open and connected, even though the session runs in the cloud.